**Tool-discouraging prompt language and Claude Sonnet 5.5**

Phrases such as "only use tools when strictly necessary" or "minimize tool calls" discourage tool use, and they are the first thing to remove when Claude Sonnet 5.5 searches too little. On chat and knowledge-work tasks, the model sometimes answers from its training knowledge even though a web search would catch details that have since changed. Examples are what is allowed, what is required, and what is charged. Research and support products are affected most, because their answers depend on current details.